**Handoff memo: our sandbox image now serves custom tools**

To the engineer taking over the sandbox image for our Claude Managed Agents (beta) deployment,

Our host launches one self-hosted container per session from a spawn script. The container's entrypoint used to be `ant beta:worker run`. We replaced it with a Python SDK entrypoint because the sandbox has to serve custom tools, one of two cases that call for an SDK entrypoint. The other case is non-default memory sync settings. This is the skeleton, with the tool code left out:

```python
import asyncio
import contextlib
import signal
from anthropic import AsyncAnthropic
from anthropic.lib.environments import EnvironmentWorker

async def main() -> None:
    async with AsyncAnthropic() as client:
        worker = EnvironmentWorker(client, workdir="/workspace")
        task = asyncio.create_task(worker.handle_item())
        loop = asyncio.get_running_loop()
        for signum in (signal.SIGINT, signal.SIGTERM):
            loop.add_signal_handler(signum, task.cancel)
        with contextlib.suppress(asyncio.CancelledError):
            await task

asyncio.run(main())
```

Please keep four things as they are.

- **The spawn script.** It needed no change, since `handle_item()` reads the same `ANTHROPIC_*` variables the script already forwards. In TypeScript the method is `handleItem()`, and in Go it is `HandleItem()`.
- **The empty `AsyncAnthropic()` call.** The client takes no credential. The worker authenticates with `ANTHROPIC_WORK_SECRET`, the secret that Anthropic issues for the session in the claimed work item.
- **The SDK floor.** Python SDK 1.5.0 is the earliest that runs on the secret with no environment key. An older worker exits with an error and runs no tool calls. If you port the entrypoint, the minimums are TypeScript SDK 0.125.0 and Go SDK 1.72.0.
- **The signal handlers.** Canceling the task on `SIGINT` or `SIGTERM` is what lets the worker upload changed memory files and remove the store directories when the container is stopped.